OpenTelemetry spans are emitted by the Anthropic Python SDK at a rate of one for each request that the SDK sends. The condition is that the application has registered an OpenTelemetry tracer provider. Registering that provider is the application's job. Once it is in place, the spans that describe Claude API requests can be sent on to an observability platform.